A tester, Wei, sees that a comparison of old and new payroll code reports no differences. Then she notices that the count of cases actually run is zero, and asks whether that still counts as a pass.

It does not. In the Code Modernization plugin for Claude Code, the equivalence stage's file, `EQUIVALENCE.json`, records the cases executed, how many came out the same, and how many differ. The plugin's `modernize-status` command treats three outcomes as a failure: any differing case, any missing case, or zero cases executed. Wei's result falls under the third. One differing case among many matching ones would fail as well, and so would one missing case.